**Q: The qs query string code vendored in anthropic-sdk-typescript comes with some warranty if it breaks, right?**

No. The BSD 3-Clause License in `src/internal/qs/LICENSE.md` of anthropics/anthropic-sdk-typescript says the copyright holders and contributors provide the software "AS IS". It disclaims any express or implied warranties, including the implied warranties of merchantability and fitness for a particular purpose. It also states that the copyright holder and contributors are not liable for direct, indirect, incidental, special, exemplary or consequential damages arising from use of the software, even if advised that such damage was possible. Loss of use, data or profits and business interruption are among the examples that the license lists.